Legacy ZDR, applied to self-hosted Managed Agents, is the single exception to the ZDR rule for Claude Managed Agents (beta). ZDR stands for Zero Data Retention, and outside that one case the feature isn't eligible for it. The design of sessions explains the rule. A session is a stateful resource, and its transcript persists until you delete it.